**Code review: a handbook Q&A loop that uploads too often**

This pull request asks `claude-opus-5-6` about an employee handbook through the Claude Files API, using the Python SDK (0.124.0 or later, no beta header; unavailable on Amazon Bedrock and Google Vertex AI). `client` is an `anthropic.Anthropic()` instance and `questions` is a list of strings.

```python
for question in questions:
    uploaded = client.files.upload(
        file=("handbook.pdf", open("handbook.pdf", "rb"), "application/pdf"),
    )
    response = client.messages.create(
        model="claude-opus-5-6",
        max_tokens=16000,
        messages=[{"role": "user", "content": [
            {"type": "text", "text": question},
            {"type": "document", "source": {"type": "file", "file_id": uploaded.id}},
        ]}],
    )
    for block in response.content:
        if block.type == "text":
            print(block.text)
```

**Move the upload above the loop.** A file ID can be reused, so one upload serves every question. Keep one `client.messages.create` call per question, each naming the same `uploaded.id`.

**Add cleanup.** Nothing here removes the handbook. Call `client.files.delete(uploaded.id)` after the loop finishes.

**The block type is right.** PDFs and text documents go in a `document` block. The PR description mentions adding an office floor plan as a PNG next. That file needs an `image` block, placed beside the text block in the user message's `content` list. The source keeps the same shape, with the ID taken from that upload's result:

```python
{"type": "image", "source": {"type": "file", "file_id": image_file.id}}
```

**Capture the answer as a string.** The summary table needs one value per question, and the inner loop only prints. This line selects the first block whose `type` is `"text"` and yields `""` when there is none:

```python
text = next((b.text for b in response.content if b.type == "text"), "")
```